Bare JSON is what the parsing step receives as its target in Anthropic's Python moderation code for the Claude API, since Claude's reply text is passed unchanged to `json.loads(text_block.text)`. The prompt is where that output shape is demanded. One instruction precedes the JSON template and asks for the object alone, and another ends the prompt by ruling out markdown and code fences:

```text
Respond with ONLY a JSON object, using the format below:
```

```text
Do not include markdown formatting or code fences in your response.
```